**Finding a lawyer: referrals in the corporate-legal setup**

The cold-start-interview skill of Anthropic's corporate-legal plugin (anthropics/claude-for-legal) adds referral advice for non-lawyers without regular attorney access. It points them to their professional regulator: the state bar in the US, the SRA or Bar Standards Board in England & Wales, the Law Society in Scotland, Northern Ireland, Ireland, Canada or Australia, or the local equivalent. According to the skill, most offer a lawyer referral service as the fastest starting point. Small businesses are also pointed to local law school clinics and, in the US, SCORE mentors, and individuals to legal aid organizations.